**Q: All we have is an export of our data, with no live systems to call. I assume we can still scaffold a commerce agent from that?**

You can. When a business has a data export and no systems, the commerce-builder plugin's `/scaffold-commerce-agent` command has the backend written the way `MockRetail` and `MockRetailMerchant`, the mock backends in `anthropics/commerce-agents`, are written. Your export is loaded at the point where those mocks load `examples/demo_common/storefront_fixtures.py` or `merchant_fixtures.py`. Only the flows that the data supports are indexed, and the backend is recorded as "fixture-backed". In the command's prototype lane, a CSV or JSON export counts as an answer to the question of where the data is.